**Are session budgets generally available yet, and where can I use them?**

Session budgets, the hard spend ceilings you set when creating a session, are part of Claude Managed Agents, which is in beta under the beta header `managed-agents-2026-04-01`. The beta is offered on three platforms: the Claude API, Claude Platform on AWS, and Claude Models on Google Cloud (Anthropic managed). Note the data retention terms as well. The feature is not eligible for ZDR (zero data retention), with one exception for self-hosted Managed Agents under Legacy ZDR. Sessions are stateful resources, and their transcripts persist until you delete them. That applies to a session paused at its budget too, since it goes idle with its history preserved.